**We process hundreds of documents with workflow runs in Claude Managed Agents, and we want only our tuned extraction agents doing the work. What needs to be configured?**

For a `multiagent_20261001` agent in Claude Managed Agents (beta) with dynamic workflows on, the ability to delegate to self-defined agents is controlled by `inline_agents`, and you have to disable it in two places. Make three changes:

1. Set `subagents.inline_agents` to `{"type": "disabled"}`. This keeps the roster.
2. Set `inline_agents` to `{"type": "disabled"}` under `workflows` as well.
3. List your extraction agents in `workflows.predefined_agents`.

Don't stop after the first step, since workflows need their own setting. Also avoid `subagents: {"type": "disabled"}` as a shortcut, because that turns the roster off along with self-defined agents.